FDA-Clinical-Protocol-Template.md, the protocol template in the clinical-trial-protocol skill of Anthropic's anthropics/healthcare repository, covers pre-existing conditions in the customizable example text of section 8.3.4. Any medical condition present when the participant is screened is considered baseline and is not reported as an adverse event (AE). If the participant's condition deteriorates at any time during the study, however, it is recorded as an AE.